SDK tracing is the part of Claude Platform's OpenTelemetry support that operates inside your application. The Anthropic SDK emits OpenTelemetry spans there for two kinds of activity: each request that the SDK sends, and each tool that the SDK's tool runner runs.